How many tool calls should a Claude API response contain once parallel calls are off: up to one, or precisely one? For up to one, choose the `tool_choice` type `auto`. For precisely one, choose `any` or `tool`, bearing in mind that models lacking forced tool use reject both of those types with a 400 error. Either outcome also needs the same flag inside `tool_choice`, namely `disable_parallel_tool_use: true`.

```json
{"type": "auto", "disable_parallel_tool_use": true}
```

```json
{"type": "any", "disable_parallel_tool_use": true}
```